The scvi-tools skill in Anthropic's Bio-Research plugin sets out five steps for its own use. First, identify the appropriate workflow from the skill's model and workflow tables. Second, read the corresponding reference file for detailed steps and code. Third, use the scripts in `scripts/` to avoid rewriting common code. Fourth, consult `references/environment_setup.md` for installation or GPU issues. Fifth, turn to `references/troubleshooting.md` for debugging.